**Design note: which Claude Code mechanism carries which customization**

A platform team wants four things from Claude Code: a formatter after every file edit, a different response tone, an extra pane in the interface, and standardized tooling on every machine. Each maps to a different mechanism.

*The formatter is a hook.* A hook is a user-defined handler that executes automatically at a specific point in Claude Code's lifecycle, for example before a tool runs, after a file edit, or at session start. Hooks are deterministic, firing at fixed points rather than at the model's discretion, which suits a step that must not depend on Claude's choice. A handler can be a shell command, HTTP endpoint, MCP tool, LLM prompt, or subagent. The configuration has three levels: the hook event names the lifecycle point, the matcher filters which events fire it, and the hook handler is what runs.

*The tone is an output style.* It changes the instructions Claude Code gives Claude in order to set behavior, tone, or format. CLAUDE.md only adds project context alongside the default instructions, while a custom output style adds its own instructions and can leave out the default software engineering ones.

*The pane is a mod.* A mod is a plugin that changes how Claude Code looks and behaves, such as by adding a pane beside the conversation. It consists of JavaScript or TypeScript event handlers.

*The fleet standard is managed settings.* IT or DevOps enforce them org-wide, and neither user nor project settings can override them. They also serve security policies and compliance requirements. Delivery is either from Anthropic's servers through the admin console, which applies only on eligible configurations, or by deployment to an OS-level path outside `~/.claude`.